Attestation is the Claude Enterprise security center's capability for controls that the page can't check, such as settings in a device management tool or a network proxy. With it, users record the current state of each control, accept risks, and flag issues in one place. The security center displays who attested and when they did so.